A startup founder's research agent, built on the Claude Agent SDK, stopped when it went over its spending limit. Checking afterward, she finds that the token counts in the final result seem too small to explain why the limit tripped.

The result's `subtype` was `error_max_budget_usd`, and on that subtype the `usage` field omits the response that crossed the budget. The very response that pushed spending over the line is missing from the numbers she added up.

Two other fields on the same result message do include it. `total_cost_usd` gives the running cost estimate, and `modelUsage` (named `model_usage` in the Python SDK) gives per-model token counts and cost. Her accounting code should read one of those whenever a run ends with `error_max_budget_usd`. Both dollar figures are estimates the SDK computes locally, so they can differ from what she is billed.